"API key" is the label that the Claude Console gives to a Developer API key, the kind of key that works with APIs that call Claude, such as Messages. The Console lists these keys on its **API keys** page. Console Admin API keys, which manage and report on an organization, have a page of their own. They are created on the Admin keys page, found at `platform.claude.com/keys/admin-keys`.